Before building a cost page for a solar installer, a contractor lists three planned queries and wonders which will be held to a short date range.

The Usage and Cost Analytics API limits the range and tag count of requests that group by project, by project tag, or by both (beta, header `analytics-usage-cost-2026-08-24`). Breaking a limit returns a `400` error.

```text
A: claude_project_ids[]=claude_proj_...
B: group_by[]=claude_project_id&group_by[]=cost_type
C: group_by[]=claude_project_id&group_by[]=model
```

Query A only filters, so these grouping limits don't apply to it. For B and C, the limits depend on whether the request has another dimension, meaning anything except `claude_project_id`, project tags, `cost_type`, and `token_type`. Query B has none, so with daily buckets it can span 31 days. Query C adds `model`, which counts as another dimension and cuts the longest range to 3 days.